An integration test for a city bus-timetable helper sets up a throwaway skill, confirms it appears, and tears it down. Run under the read-only role, the test fails at its very first step, although an older check that only reads skills still passes.

Claude Models on Google Cloud (Anthropic managed) divides skill permissions in Google Cloud IAM this way:

```http
POST   /v1/skills             # skills.create
GET    /v1/skills             # skills.list
GET    /v1/skills/{skill_id}  # skills.get
DELETE /v1/skills/{skill_id}  # skills.delete
```

`skills.list` and `skills.get`, which also covers reading versions and their content, belong to all three predefined roles: `roles/claude.admin`, `roles/claude.user` and `roles/claude.viewer`. `skills.create` and `skills.delete` act on whole skills and belong only to Admin and User. The same holds for `skills.update`, which governs adding and deleting versions. The full test needs `roles/claude.user`, while the read-only check can stay on Viewer.